An `org_security_control_attestation_updated` activity is one element of the `data` array that Anthropic's Compliance API Activity Feed returns. Its fields include `id`, `type`, `created_at`, `organization_id`, `organization_uuid`, `actor`, `control`, `action` and `status`. The list is not exhaustive, since Security posture activities have more fields and values. This example omits the `actor` object for brevity:

```json
{
  "id": "activity_01Hq7ZtYc4Vb2NmKx8RsPd3W",
  "type": "org_security_control_attestation_updated",
  "created_at": "2026-10-20T15:04:00.220114Z",
  "organization_id": "org_01JuY4bkwkH1x4PodBJaWmh2",
  "organization_uuid": "91012d09-e48b-438e-a489-1bebfd8fa6f9",
  "control": "directory_sync_enabled",
  "action": "attested",
  "status": "accepted_risk"
}
```